Ad hoc is the first and lowest of four levels in the example maturity model from Anthropic's code modernization playbook. An organization at this level deals with its legacy systems only when something forces it to: a failure, programmers who are retiring, or a regulatory deadline. When that moment arrives, the playbook says, teams scramble to decode undocumented code and to patch 30-year-old systems.